A runbook drafted for an airport lounge's concierge agent says "remove the old certificate, then upload the new one." Followed literally, it would leave the agent's MCP tunnel with no active CA certificate, and such a tunnel cannot accept connections. MCP tunnels, in research preview on Claude Platform, carry traffic to MCP servers in a private network, and each tunnel holds up to two active certificates so that old and new can overlap.

The corrected runbook, carried out on the tunnel's detail page in the Claude Console, reads:

1. Register the new certificate while the old one stays active.
2. Redeploy the proxy with the new key pair.
3. Confirm that traffic is flowing.
4. Only then click **Revoke** on the old certificate's row.

The old row stays in the list afterward, carrying a **Revoked** badge.